The diagnostics reference of the ad-manager skill is a file in Anthropic's Small Business plugin. It is kept in the GitHub repository anthropics/knowledge-work-plugins at `small-business/skills/ad-manager/reference/diagnostics.md`. Its stated subject is "How to read an ad account without fooling yourself," and it covers cutoffs, minimum data volumes and what each signal actually means. It starts from two claims: small accounts produce noisy numbers, and most bad ad advice is a two-week swing read as a trend.